**Pending `agent.tool_use` event: is it always an approval?**

*We moved our Claude Managed Agents setup to a self-hosted sandbox. A session is now waiting on an `agent.tool_use` event, and I can't find anything to approve. What else could it want?*

It may want the tool's result. When the sandbox is self-hosted, an `agent.tool_use` event can be waiting for your own sandbox to return the result of that tool call. Check whether your sandbox has sent the result back.

To see which events an idle session is waiting on, fetch its latest `session.status_idle` event. If `stop_reason.type` is `requires_action`, the IDs are in `stop_reason.event_ids`. This applies to the Managed Agents beta.